Custom instructions for a scope in Claude Tag are where Claude learns what a connected Google Cloud identity is for. After connecting the identity, the admin adds a line such as:

```text
Use the Cloud Storage JSON API at storage.googleapis.com to read the bucket example-reports. Google Cloud access is already set up.
```

The example names the API, the host, and the bucket, and it tells Claude that access already exists.